**Forum thread: 400 after removing an unused tool on Claude Sonnet 5.6**

> **Question.** My agent on the Claude API drops tools from `tools` once a task phase ends. On the next turn, which sends back the earlier thinking blocks, I get a 400 about a signature. My backoff wrapper tried five times with no luck. Is this an outage?

**Accepted answer.** It isn't an outage. You have hit the preserved-thinking (history-editing) check. A thinking block is tied to the context it was produced in: the system prompt, the tool list and the earlier messages. Pruning a tool changes that context, so blocks created before the pruning no longer match. On Claude Sonnet 5.6 the check covers every account, as it does on Claude Opus 5.6, Claude Fable 5.2 and Claude Mythos 5.2, and on Claude Mythos 5.1 via the Claude API, Vertex or Foundry.

Compare your error with this text:

```
messages.N.content.M: Invalid `signature` in `thinking` block. The block is bound to a different conversation. Remove the block, or set `thinking.block_binding.prefix_mismatch_behavior` to "drop_block".
```

If your request didn't carry the beta header for that setting, one more sentence names the header. You may also see a sentence identifying the first message that changed.

Take this error out of your backoff wrapper. An identical body fails identically however long you wait, so the request has to change before you send it again. Expect it outside generation calls too, because `count_tokens` can answer that body with the same 400.

For the permanent fix, stop pruning. Leave the tool list, system prompt and earlier messages exactly as they were when the thinking blocks were produced.